**Web fetch shares its allowlist with the Chat sandbox**

Web fetch in Chat in Claude Desktop on third-party (3P) checks requests against `allowedEgressHosts`, the same list that the advanced file analysis sandbox (the VM where Claude runs code on attachments) uses. As a result, a host added for web fetch is also reachable by sandbox commands in Claude Desktop 2.42304.0 or later. The exception is an entry that opens the host to web fetch alone. By default those commands run unprompted and can upload readable data to a listed host.